**`origin: { kind: "task-notification" }` on results**

`task-notification` is an origin kind found in the `origin` field of `SDKResultMessage` in the TypeScript Agent SDK. Results with this kind include two groups. The first is synthetic follow-up turns that the SDK injects, for example when a background task finishes. The second is cloud scheduled tasks whose trigger fired and server-verified messages from your other sessions, and each of these also carries a `subkind`.

```typescript
if (message.type === "result" && message.origin?.kind === "task-notification") {
  console.log(message.origin);
}
```